**Building a well-behaved autocompletion handler in an MCP server**

Sorting by relevance, fuzzy matching where it is appropriate, limits on request rate, and validation of every input are the practices expected of a Model Context Protocol (MCP) server that suggests argument values. Each is stated as a SHOULD for servers. Two of them, input validation and rate limiting, are additionally MUST-level security rules for implementations. These four recommendations apply to the server side of MCP completion, which answers `completion/complete` requests.